**What does the Python call look like for connecting Linear's MCP server to an existing Managed Agents session?**

Call `client.beta.sessions.update()` with the session ID and an `agent` dictionary containing `tools` and `mcp_servers`. In Claude Managed Agents (beta), the example pairs an `mcp_toolset` entry with a server entry, both using the name `linear`:

```python
client.beta.sessions.update(
    session.id,
    agent={
        "tools": [
            {"type": "mcp_toolset", "mcp_server_name": "linear"},
        ],
        "mcp_servers": [
            {"type": "url", "name": "linear", "url": "https://mcp.linear.app/sse"}
        ],
    },
)
```

Both arrays replace the session's current ones in full, so this call as written leaves only the Linear toolset and server. Include any other tools and servers the session should retain, with their settings. The session must be `idle`, and the change stays local to it.